**Q: Did the Claude Code binary shrink in 2.1.251? And is that related to my Mathematica code losing its colors?**

Yes on both counts. Claude Code 2.1.251 improved install size, making the native binary about 5 MB smaller.

The release also removed syntax highlighting for six rarely used languages: 1c, gml, isbl, mathematica, maxima, and sqf. That removal made the binary 2.5 MB smaller. Since mathematica is one of the six, Claude Code 2.1.251 no longer has syntax highlighting for it. The two size figures are listed with separate changes: about 5 MB with the install-size improvement, and 2.5 MB with the highlighting removal.